**Q: I assumed approvals in Claude Cowork were just on or off. But the picker says "Auto", and one menu option is grayed out. What am I looking at?**

Claude Cowork has three approval modes, not two, and each has a full name in the menu and a short label on the picker:

| Menu name | Picker label |
| - | - |
| Manually approve | Manual |
| Automatically approve | Auto |
| Skip all approvals | Skip |

"Auto" therefore means Automatically approve is selected. A grayed-out entry is a mode that can't be used with the model you've selected. On Team and Enterprise plans, an admin also decides which modes members get. This picker sits below the message box on accounts where Chat and Cowork are separate options. Be careful with Skip all approvals, which can put your data at risk.